**Does passing `--settings` to Claude Code permanently change my config?**

No. The `--settings` flag lasts for one session and writes to no file. For example:

```bash
claude --settings '{"spinnerTipsEnabled": true}'
```

This session shows the one-line tips under the spinner even if your settings files say `false`, because the command line ranks above project local, shared project, and user settings. Managed settings deployed by your organization are the exception: they rank higher, and `--settings` can't override a managed key.

There is nothing to clean up afterwards. Start Claude Code again without the flag, and the values from your files apply as they did before.